**What single exception type should I catch around Claude calls in PHP?**

Catch `Anthropic\Core\Exceptions\APIException`. The Anthropic PHP SDK throws a subclass of it in two situations: when the SDK can't connect to the Claude API, and when the API returns an error response with a 4xx or 5xx status. One `catch` block on the parent class therefore handles both kinds of failure:

```php
use Anthropic\Core\Exceptions\APIException;
use Anthropic\Messages\Model;

try {
    $message = $client->messages->create(
        maxTokens: 1024,
        messages: [['role' => 'user', 'content' => 'Summarize PSR-18.']],
        model: Model::CLAUDE_OPUS_5_6,
    );
} catch (APIException $e) {
    // handle the connection failure or the 4xx/5xx response
}
```

The object you receive is always one of the subclasses, so you can add more specific handlers where different errors need different treatment.